`write:members` and `write:rbac_groups` are the two write scopes in the Admin API's user management endpoints for Claude Enterprise (claude.ai). The first is required for `POST` and `DELETE` on member and invite endpoints, and the second for `POST` and `DELETE` on group endpoints. One action needs both on the Enterprise Admin API key: assigning the `managed` role, held by members whose permissions come from the custom roles attached to their groups.